An existing project may still name an older Voyage AI text embedding model, and it helps to know which current model descends from it. The latest `voyage-4-large` follows `voyage-3-large`; `voyage-4` follows `voyage-3.5`; `voyage-4-lite` follows `voyage-3.5-lite`; and `voyage-code-4` follows `voyage-code-3`. Those four predecessors accept 32,000 tokens of context and return 1024-dimension vectors by default, with 256, 512, and 2048 as choices. For lifecycle status and the recommended replacement, check "Model deprecations, lifecycle states, and support" in MongoDB's documentation.